**Sorting prompt inputs by how often they change**

Customers of an online wine shop chat with a pairing assistant. Its requests combine the shop's pairing handbook, the taste preferences a customer picks when the chat opens, and whatever dish they just asked about. The developer concatenates these in no particular order and wants the repeated parts reused.

Prompt caching in the Claude API matches on the prompt's prefix, so a change invalidates everything after it. Position should therefore follow stability, relative to the `cache_control` breakpoints that mark where cached portions end:

- **Never changes** (the handbook): early in the prompt, before any breakpoint.
- **Changes per session** (the taste preferences): after that global prefix, cached per session.
- **Changes per turn** (the latest dish): at the end, after the last breakpoint.

Arranged this way, a new question leaves both cached portions intact, and a new customer's preferences leave the handbook's cached prefix intact.